"It's only Markdown," says a developer at a smart-thermostat maker, approving a contractor's pull request without opening the files under `.claude/skills`. If a Claude Managed Agents (beta) session mounts that repository through the `github_repository` resource, those files are repository skills, and repository skills are agent instructions. The mounted repository is therefore part of the agent's trust boundary.

Anyone who can commit can add or change a skill, whether through a merged external pull request, a compromised dependency, or a contributor's access. The platform loads the skill at session start with no review step, and session tools such as `bash` and `web_fetch` give its instructions real reach. The thermostat team should mount only repositories it trusts, and it should review `.claude/skills` before mounting any repository that accepts outside contributions. This discovery happens in cloud sandboxes.